**When is matching on the token subject a good idea for Claude federation, and are there gotchas?**

Reach for `subject_prefix` in a Claude API Workload Identity Federation rule if your issuer always writes the subject in the same format. GitHub Actions writes it in more than one format, which is a reason to match on `claims` there instead.

Make the prefix specific: it should name your organization or project, plus the branch or environment. The gotcha is the wildcard. A `subject_prefix` without a trailing `*` must equal the whole subject, so despite the field's name, a partial value needs the `*` at the end to match longer subjects.